**Q: I collect boolean Claude Code settings from the activity feed by matching types that end in `_enabled`. Will that catch the environment and compute ones?**

It will miss three of them. In a `ClaudeOrganizationSettingsUpdated` activity from the Compliance API's `GET /v1/compliance/activities`, these Claude Code settings appear in the `updates` array under types with no `_enabled` suffix:

- `"claude_code_hide_managed_environments"` for the hide managed environments setting
- `"claude_code_allow_session_pool_moves"` for the allow session pool moves setting
- `"claude_code_disable_anthropic_compute"` for the disable Anthropic compute setting

They are still boolean settings. Each has a `current_value` and a `previous_value` that are optional and hold a boolean or null. List the exact identifiers in your code instead of inferring the value type from a suffix.